**From molecule to patient: the sequence of the Drug Background**

For a drug or biologic, the clinical-trial-protocol skill of Anthropic's healthcare plugin (GitHub: anthropics/healthcare) has Claude write the Drug Background of a protocol's Introduction in five stages.

**Stage 1, the compound.** The drug description gives the chemical, generic and trade names, the drug class, a brief account of molecular structure, and the formulation.

**Stage 2, the target.** Mechanism of action identifies the biological target, says how the drug acts on it (as agonist, antagonist or inhibitor), describes downstream effects, and connects the mechanism to the disease's pathophysiology.

**Stage 3, the drug in the body.** Pharmacology is reported where known. Pharmacokinetics is broken into absorption (bioavailability and Tmax, the time to peak concentration), distribution (Vd, the volume of distribution, and protein binding), metabolism (CYP enzymes and metabolites) and excretion (t1/2, the half-life, and renal or hepatic elimination). Pharmacodynamics covers dose-response, time course and target engagement.

**Stage 4, laboratory and animal work.** Nonclinical studies begin with preclinical efficacy from in vitro studies, animal models and dose-response data. Toxicology follows, covering acute and chronic toxicity, carcinogenicity and genotoxicity, reproductive toxicity and the NOAEL (no-observed-adverse-effect level). The stage ends by translating to humans through a human equivalent dose calculation and a rationale for the starting dose.

**Stage 5, people.** Prior clinical experience starts with Phase 1: first-in-human studies, dose escalation, the MTD (maximum tolerated dose) or RP2D (recommended Phase 2 dose), the safety profile and PK/PD. If Phase 2 studies exist, the protocol reports the indications studied, efficacy signals and safety in the target population. It then notes any approved indications and lists ongoing trials in other indications by NCT number, the trial registry identifier, taken from the skill's Step 1 research.